An organization deploying the Claude Office add-in to Outlook as well as to Excel, Word or PowerPoint needs a second manifest file. The cloud provider keys are repeated unchanged from the office manifest. Whether `graph_client_id=<value>` is included depends on the app in use: it is left out when the organization uses Anthropic's app via the consent URL, and it is added only when it does not. The claude-for-msft-365-install plugin produces this second file through a separate run of `build-manifest.mjs` with the host `outlook`:

```bash
node "${CLAUDE_PLUGIN_ROOT}/scripts/build-manifest.mjs" outlook manifest-outlook.xml \
  <same provider keys as the office manifest> \
  graph_client_id=<value>   # only if NOT using Anthropic's app via the consent URL
```